A business journalist is writing about what happens inside a company once nearly all of its programmers use AI. He needs figures from a named company, and he needs to know whose figures they are.

The description of Spotify's Code with Claude session in London supplies two. It said that 96% of Spotify engineers coded with AI and that PR frequency was up 60%. A PR, or pull request, is a proposed change to a codebase. From these numbers the description drew a conclusion: at Spotify, the constraint had moved from writing code to orchestrating it.

In his article, the journalist should attribute both figures to the description of the session given by Niklas Gustavsson, Spotify's Chief Architect & VP of Engineering, and present them as the state of things at the time of that session.